Suppose a support agent notices that an escalation was given the wrong severity or routed to the wrong owner, or the team wants different rules for when a person gets alerted. The agent can make that change directly, because Claude Tag lets everyone in the escalations channel correct severities and owners and alter when Claude alerts someone. Being a member of the channel is enough.